The Intercom plugin for Claude Code reaches a user's Intercom workspace by connecting to Intercom's MCP (Model Context Protocol) server. Its access to the workspace data is read-only. Through that connection the plugin can search conversations and look up contacts and companies, but it does not have write access to the data held in the workspace.